**Glossary: how rfq-to-quote labels the strength of its evidence**

The `rfq-to-quote` skill, part of Anthropic's Claude for Manufacturing plugin, marks how far each input to a quote can be trusted. These are the labels and terms met between steps 6 and 9.

**`probable_standard`**: Applied at step 6, where cost history, comparables, routings and operation actuals come in through the `data-consolidate` skill and the ERP. Under the backflush check, actuals that agree within 1% all receive this label, including those that do not equal the routing.

**`from_text`**: Carried by every dimension on design path A, where the estimating model is built from text specs.

**ROM**: A rough order of magnitude figure. Path A yields only this and never a firm quote.

**Unverified import**: The standing of path C1. A STEP file is imported and read, and nothing is generated.

**Saved as new**: The rule on path B. A different prior part's model is opened, changed to match the drawing and saved as a new document, so the prior model is never overwritten. If that model is unavailable, the line falls back to path C2, which builds from the drawing.

**Feature path and CAM path**: The two routes to hours at step 9, which runs through the `quote-build` skill and its `reference/hours-ladder.md`. The feature path is always used. The CAM path depends on Fusion Manufacturing and plant cutting data being present. Each toolpath is verified by geometry.

**Low, expected, high**: The three values given per operation for setup hours and run minutes at step 9.

**Basis**: The label attached to each of those hour figures to show how it was derived.